**`name` plus `toolset_name`: the dispatch key for computer use calls**

`name` and `toolset_name` together identify an action requested through `computer_toolset_20260801`, Claude's computer use toolset. `name` holds the member tool, and `toolset_name` is `"computer"`:

```json
{
  "type": "tool_use",
  "id": "toolu_01A9r5kQm2LxWc7vT3nZ4bJs",
  "name": "left_click",
  "toolset_name": "computer",
  "input": { "coordinate": [500, 300] }
}
```

The earlier beta tool versions set `"name": "computer"` and placed `"action": "left_click"` inside `input`. That `action` field is gone from member inputs, while fields such as `coordinate` are unchanged. Handlers dispatch on the two names, and the agent loop walks through every `tool_use` block in a response instead of stopping after the first.